**For my Claude sublease summaries I listed two parties and the monthly rent. That covers the people and the money, right?**

It leaves out a party and several terms. The example Python list for summarizing a sublease with Claude, `details_to_extract`, names three parties: the sublessor, the sublessee and the original lessor. Its term-and-rent item asks for four things: the start date, the end date, the monthly rent and the security deposit. These are the two relevant entries, excerpted from the six-item list:

```python
details_to_extract = [
    "Parties involved (sublessor, sublessee, and original lessor)",
    "Term and rent (start date, end date, monthly rent, and security deposit)",
]
```

Spell out each detail that you want, since Claude can struggle to know what to include in a summary without clear direction.